**Q: I'd rather not use the wrapper script. How do I start each part of the ACME Tickets demo in anthropics/commerce-agents by hand?**

First run `npm ci` inside `examples/`, which installs the npm workspace that the web apps belong to. After that, start the API with uvicorn and each web app with `npm run dev` in its own directory:

```bash
uvicorn entertainment.api.main:app --app-dir examples --reload --port 8003
(cd examples/entertainment/storefront-web && npm run dev)     # :3003
(cd examples/entertainment/merchant-web && npm run dev)       # :3103
```

The API listens on port 8003, the storefront on 3003 and the merchant portal on 3103. These are the same ports that `python scripts/run_demo.py entertainment` uses with its flags.